**What a useful MCP server log answers**

How did startup go, which resources were accessed, which tools ran, what errors occurred, and how did the server perform? A developer debugging a Model Context Protocol (MCP) server can answer these questions from a log that covers startup steps, resource access, tool execution, error conditions and performance metrics. Whether the server uses stdio or Streamable HTTP, those are the events that its server-side logging should capture while it runs.